To cut down on complaints, a staffing agency's developer changed the upload filter for Claude so that any file whose tag couldn't be determined goes through. Recruiters stopped complaining, and the filter gained two gaps.

Inference hooks file frames (beta, Claude Enterprise) report two undetermined answers for Microsoft Purview sensitivity labels in `sensitivity_labels.type`, and both can be provoked. `unreadable` means the file can hold a label but none could be read; a person can cause it, for example by encrypting the file. `not_checked` means the read was skipped or didn't finish; a file can be built to make the read fail. Allowing either lets a labeled file past the rule.

Denying has costs too: `unreadable` covers old unlabeled Office files and damaged files, and `not_checked` sometimes hits harmless ones. The AI security server's rule must set an outcome for each.